When the API rejects an image from a computer toolset driver for being over the model's image limits, the fix belongs in the driver, because the Anthropic Python SDK does no image resizing of its own. A second rule concerns where a magnified region comes from: it should be captured at the display's resolution, and the scaled screenshot is the wrong thing to take it from. That rule governs the `zoom` tool of a `BetaAbstractComputerToolset20260801` subclass, the SDK's beta base class for desktop drivers.